**Q: Where did Claude Code's `/code-review` command come from, and can it comment on my GitHub pull request?**

It began as a rename. Claude Code 2.1.147 (May 21, 2026) renamed `/simplify` to `/code-review` and changed its job: the command reported correctness bugs at an effort level you chose.

```text
/code-review high
```

Passing `--comment` posted the findings as inline GitHub PR comments. The old cleanup-and-fix behavior of `/simplify` was removed in that release.

The story continued afterwards. Version 2.1.152 (May 27, 2026) made `/code-review --fix` apply findings to the working tree, and 2.1.154 (May 28, 2026) made `/simplify` a cleanup-only review that applies its fixes.